Closing the books at month-end, screening know-your-customer (KYC) files and putting together pitchbooks are examples of the jobs that Anthropic addressed with agent templates in May 2026. Among the ten finance agents that Claude's plugin list shows are ones named Month-end closer, KYC screener and Pitch builder. All three belong to Anthropic's ten ready-to-run agent templates for financial services.